**The company aiming to lead back-office AI in Japan**

Becoming Japan's leading back-office AI company is the goal that Anthropic's Claude Code case study attributes to a financial software firm moving from digital transformation to AI transformation. More than 17 million individuals and 400,000 businesses use its cloud-based products, which cover personal finance, accounting, payroll and invoicing. That firm is Money Forward, which dates from 2012 and ranks among the largest companies of its kind in Japan.